A site reliability engineer, Ingrid, suspects that Claude Code is dropping one tool from an MCP server (a server that adds tools), and she wants written confirmation before she files a ticket with the vendor.

The debug log provides it. She starts a session from her shell with debugging on:

```bash
claude --debug
```

Claude Code then writes to `~/.claude/debug/<session-id>.txt`. If a tool's full name is longer than the 128 characters the API accepts, the log contains this message:

```text
Tool "mcp__<server>__<tool>" is not sent to Claude: its name has <N> characters and the API accepts at most 128
```

The line gives Ingrid the tool's full name and its character count. It confirms that Claude Code left that tool out, while the server's other tools keep working. Before v2.1.292, Claude Code sent such tools anyway.